A publisher licenses a Claude-powered editing tool from another company and has agreed to hold the storage bucket in its own AWS account. Its cloud engineer finishes running Terraform, then searches for a button to verify the work and finds nothing to press.

For a customer-held Enterprise Frontier Safeguards (EFS) bucket, that step belongs to the company offering Claude. That company registers the bucket and presses "Test setup"; the customer does neither.

The engineer's part has a before and an after. Ahead of applying the EFS Terraform file, she sends the tool's vendor three values: the AWS account's ID, the bucket's name and the AWS region. Once the apply has finished, she tells the vendor so it can run the test. Wherever the file's instructions mention the Claude Console or point to Anthropic, she turns to the vendor instead.